Webhooks and custom servers, pieced together by customers themselves, were how people ran Claude inside their workspace once a demo of agents working on a kanban board had gone viral. The workspace was Notion, and its Product Manager Eric Liu read this as customers being "willing to jump through hoops" for a native agent experience. Liu also noted, in Anthropic's case study of Notion, that Claude was the one people wanted most.